Knowing a tool's configured policy is not enough to predict whether a Claude Managed Agents call will need approval. Under `{ type: 'always_ask' }` it will. Under `{ type: 'auto' }` the client is asked when the server reaches no determination, while calls the server denies never come to the client for confirmation. The per-call result is written on the tool-use event, in the field `evaluated_permission`. Gating on `evaluated_permission === 'ask'` catches both the `always_ask` case and the undetermined `auto` case with a single comparison, so that value decides when to send `user.tool_confirmation`.